**`onUserJoin` and `onUserLeave` in the Zoom Video SDK Linux example**

`onUserJoin` and `onUserLeave` are `BotDelegate` callbacks in the Zoom plugin's Linux session-join example. Each receives an `IZoomVideoSDKUserHelper*` and an `IVideoSDKVector<IZoomVideoSDKUser*>* userList`. Both follow one pattern: return if `userList` is null, loop from 0 up to `GetCount()`, fetch each entry with `GetItem(i)`, null-check it, and read `getUserName()`.

```cpp
void BotDelegate::onUserJoin(IZoomVideoSDKUserHelper* pUserHelper,
                            IVideoSDKVector<IZoomVideoSDKUser*>* userList) {
    if (!userList) return;

    int count = userList->GetCount();
    printf("[EVENT] %d user(s) joined\n", count);

    for (int i = 0; i < count; i++) {
        IZoomVideoSDKUser* user = userList->GetItem(i);
        if (user) {
            printf("  User: %s\n", user->getUserName());
        }
    }
}
```